The Platform Zero Data Retention terms come after a conversation with the account team for any company that uses a cloud platform and wants its customers (end customers) to apply to Anthropic for zero data retention (ZDR). The team might need to set up access before the terms are accepted. Using a cloud platform doesn't change where user profiles and enrollment links originate: the company creates both from an organization on the Claude API.